The frontend-design skill in anthropics/claude-plugins-official states that "Typography carries the personality of the page." It says a page can use one type family or two, and that two families should be clearly distinct. Typefaces are to be picked deliberately, not taken from the default families one would reach for on any other project. The skill also asks for a clear type scale that follows the default guidance of The Elements of Typographic Style, with intentional weights, widths and spacing, and for headline type to play an active part in the design.